When an Amazon Bedrock guardrail acts on a request that passes through the Claude apps gateway, an operator may need to know which filter was responsible. Claude Code's October 30, 2026 release, version 2.1.314, gave Bedrock upstreams a way to log the filter that fired while omitting the matched text from that log. The upstream option that provides this record is called `guardrail_trace`.